**Strict-limit system prompt text and its results**

This text is only for applications whose word or character limit is strict. Claude Opus 5.6 can go slightly over a limit, so the text tells it to aim lower:

```text
When you're given a maximum word or character count, by the user or in these instructions, aim for about 70% of it, because your replies come out longer than you estimate. When you edit the user's own text or write a piece for a form or application, stay just under the limit instead. A limit given with one request covers only that reply, and one set for the whole conversation holds for later replies until the user asks for something longer. Go over a limit rather than leave out safety information.
```

In Anthropic's testing, nearly all replies stayed within the limit, and most were about 20 percent under it. Safety information can still push a reply over.